**HTTP 429 with `rate_limit_error`: the shared-limit refusal**

HTTP 429 Too Many Requests with `error.type` set to `rate_limit_error` is how the Claude Compliance API refuses a request once the shared limit, 600 requests per minute per parent organization, has been exceeded. Match on the status and the type, because the message text might be reworded. An integration that needs a higher limit should contact its Anthropic representative.

```json
{
  "error": {
    "type": "rate_limit_error",
    "message": "Compliance API rate limit of 600 requests per minute per parent organization has been exceeded. Retry after the time indicated by the retry-after header. Quote the request-id response header when contacting Anthropic support."
  }
}
```